An airline's rebooking assistant must survive storm days, and the capacity planner needs ceilings for the Claude API's Scale tier.

On Scale, Claude Opus 5.6/5.5, Sonnet 5.6/5.5, and Haiku 5.5 each allow 13,000 requests per minute (RPM), 10,000,000 input tokens per minute (ITPM), and 2,000,000 output tokens per minute (OTPM). Claude Opus 5, Opus 4.x (Opus 4.8, 4.7, 4.6, and 4.5 pooled), Sonnet 5, Sonnet 4.6, and Haiku 4.5 keep those token limits but stop at 10,000 RPM. Claude Fable 5.2 and the Fable 5.1/Fable 5 group each get 13,000 RPM, 4,000,000 ITPM, and 800,000 OTPM.

If the storm-day estimate is 12,000 requests and 1,500,000 generated tokens per minute, Claude Sonnet 5.6 fits, Sonnet 5 falls short on RPM, and Fable 5.2 falls short on OTPM. These figures are maximum allowed usage, not guaranteed minimums.